**Q: A colleague told me that launching ip-legal setup from inside a project folder can limit which files it reads. True?**

Yes, it can. The cold-start-interview skill of the claude-for-legal ip-legal plugin includes an install scope check before the orientation. If the working directory is inside a project rather than your home directory, Claude is told to warn you once that the plugin may be project-scoped, meaning it can read only files in that directory. You then confirm one of two options: continue with project scope and move your files into that folder, or pause and reinstall user-scoped as described in QUICKSTART.md. User scope is the suggested choice for reading documents from places like Downloads, Documents or Dropbox. When the working directory is your home directory, the check is skipped silently.